An analyst checking a draft merger profile spots a revenue figure that looks off and wonders where the raw numbers behind the document were kept. With S&P Global's tear-sheet skill, published in anthropics/financial-services on GitHub, the IB/M&A reference tells Claude to write each query's results immediately to files in `/tmp/tear-sheet/`:

- `company-profile.txt` for the profile query
- `financials.csv` for raw financials
- `segments.csv` for segment data, skipped if no segment data is returned
- `valuation.csv` for the company's multiples
- `peer-comps.csv` for peer data
- `ma-activity.csv` for the company's deals
- `relationships.txt` for business relationships and ownership

For a revenue question, `/tmp/tear-sheet/financials.csv` is the file meant to hold the raw income statement, cash flow and debt figures that Claude retrieved. A missing `segments.csv` can simply mean that the data tools returned no segment data.